An online tutoring company's programmer wants her Windows meeting assistant to connect to a Zoom lesson's audio without making any sound of its own. The `SetupControllers()` example in the Windows Meeting SDK authentication guide, found in the Zoom plugin for Claude in anthropics/knowledge-work-plugins, shows the sequence. It fetches the `IMeetingAudioController`, the object that manages meeting audio, from the meeting service. After confirming the pointer is not null, it calls `JoinVoip()` and then mutes itself with `MuteAudio(0, true)`.

```cpp
// Call this ONLY after MEETING_STATUS_INMEETING
void SetupControllers() {
    IMeetingAudioController* audioCtrl = g_meetingService->GetMeetingAudioController();
    if (audioCtrl) {
        audioCtrl->JoinVoip();
        audioCtrl->MuteAudio(0, true);  // Mute self
    }
}
```

Timing matters: the function belongs after the `MEETING_STATUS_INMEETING` status, because controllers are not available before the app is in the meeting.